Before approving a plain-English query tool, an engineering manager wants a real example in which one question needs a join, a filter and a sort.

The Claude Cookbook guide "Text to SQL with Claude" (published September 23, 2024), whose Python setup sets `MODEL_NAME = "claude-sonnet-5-5"`, shows such a run. It uses chain-of-thought prompting, in which the model lists its steps before answering, on a SQLite test database with `employees` and `departments` tables. The question was "What are the names and hire dates of employees in the Engineering department, ordered by their salary?"

In that run, Claude's steps were to join the two tables, match `employees.department_id` with `departments.id`, filter on `departments.name`, select names and hire dates, and sort by salary. It then produced:

```sql
SELECT e.name, e.hire_date
FROM employees e
JOIN departments d ON e.department_id = d.id
WHERE d.name = 'Engineering'
ORDER BY e.salary;
```

The manager can compare each step with the matching clause.